Progress update blocks can close a response as well as introduce a tool call. Normally one of these thinking blocks holds a short note placed directly ahead of a call. When a response from a supported model such as Claude Opus 5.5 is cut off before it finishes, the last block can be a progress update saying that the response was cut off. Code that reads updates through the Messages API beta (`thinking.display` set to `"updates"`) should allow for an update in that final position.